`plugin_id` is a string-or-null field on each row of the Claude API's Get Skill Usage response (`GET /v1/organizations/analytics/skills`), which is open to Claude Enterprise organizations with a `read:analytics` API key. It identifies the plugin that the skill came from, using the ID as the Plugins API returns it. The field is null in two cases: when the originating plugin isn't known, and when the plugin is one of Anthropic's.